Two weeks was the time between the initial idea and a live production release for a tool that helps auditors request documents from their clients. The tool ran on Claude, and it was the first AI-powered product shipped by the accounting firm Armanino, according to Anthropic's customer case study on the firm's use of Claude on Amazon Bedrock.